An operations engineer collects Claude Code telemetry from forty build machines through OpenTelemetry. One machine is behaving differently from the rest, but the data carries no machine name, so she cannot tell which. She has considered tagging each machine by hand in her collector.

Claude Code 2.1.326 (November 16, 2026) added `OTEL_RESOURCE_INCLUDE_HOST` for this purpose. It includes `host.name` and `host.id` in the OpenTelemetry resource attributes, the labels that describe where telemetry came from.

The option is off by default, so updating Claude Code alone does not add the two attributes. She has to turn on `OTEL_RESOURCE_INCLUDE_HOST` for the machines she wants to identify, each running 2.1.326 or later. Her data then carries `host.name` and `host.id`, which she can use to tell the machines apart.